Spans can keep arriving for a short time after an admin shuts off a Claude API OpenTelemetry destination, because deliveries cease within about a minute of disabling or deleting it. Both actions are on the destination's own page in the Claude Console, which opens from the OpenTelemetry settings page with the **Workspace** filter set to **All**. That page also lets an admin turn the destination back on with **Enable** or edit settings and click **Save**. To shut it off, click **Disable**, or choose **Delete** under **More actions**.